An AI impact assessment asks whether a system is designed and deployed responsibly, while a PIA asks whether personal data is handled lawfully, so one cannot stand in for the other. Where personal data is in play, both are needed, and Claude is told to recommend `/privacy-legal:pia-generation [system name]` alongside the assessment, provided that plugin is installed. The instruction comes from Anthropic's aia-generation skill, part of the ai-governance-legal plugin in the claude-for-legal repository.